**What makes the breakdown-diagnosis skill in Claude for Manufacturing flag a failure as a safety issue?**

The skill sets `safety_flagged: true` when the evidence shows any of six triggers, and it writes which one, with its evidence, in `safety_reason`:

- a seized or locked rotating part: spindle, chuck, bar feeder, conveyor
- a defeated, bypassed or failed guard or interlock
- stored energy: springs, counterweights, a part under load, a raised axis
- hydraulic or pneumatic pressure that has to be bled before work
- an electrical fault: a trip, a burnt smell, exposed or damaged wiring
- a fault that was cleared by restarting rather than fixed ("ran off and restarted") and is now repeating

One trigger is enough, and the flag is surfaced before any diagnosis.